**Which analytics endpoints limit or refuse a product breakdown**

Breaking Claude organization analytics out by product does not work the same way everywhere. On one endpoint, grouping or filtering by product gets the request rejected, because the dimension is unsupported: putting `product` in `group_by[]` or `filter[]` fails on `/apps/chat/projects`. On another, the values that appear are confined to surfaces that create artifacts, namely `chat`, `claude_code`, `cowork` and `chat_cowork_unified` (Chat and Cowork unified). That second Claude API endpoint is `/artifacts`.